**Which guidance wins in a Claude Tag channel**

Suppose a note that Claude saved for itself says one thing and a rule that a person wrote for the channel says another. In Claude Tag, the person's rule takes precedence. That deliberately written rule belongs to the channel instructions, which are read at every new thread. The self-written note belongs to memory, which Claude fills on its own initiative or on request and treats as advisory only. These two stores are where all channel feedback to Claude Tag ends up, and they are how Claude learns from the people it works with.